A translation tool for indie game studios lets each studio bring its own Claude API key. The tool's Python backend reads that key from the studio's settings at run time, so a single credential set in the server's environment cannot serve every job.

The Anthropic Python SDK handles this with the client's `api_key` argument, which injects a specific key:

```python
import anthropic

def client_for(studio_key):
    return anthropic.Anthropic(api_key=studio_key)
```

The general shape is `anthropic.Anthropic(api_key="your-api-key")`. It is meant only for cases like this one, where a particular key must be supplied. When the developer is simply working locally, the preferred form is `anthropic.Anthropic()` with no arguments, which resolves credentials from `ANTHROPIC_API_KEY`, `ANTHROPIC_AUTH_TOKEN` or an `ant auth login` profile and keeps the key out of the code.